A crossword publisher's grid-building app shows every blocking request from its helper agents on one feed. One afternoon the clue-checking helper carries on past a file edit that never happened, and the feed says nothing about it.

The app runs on Claude Managed Agents (beta, header `managed-agents-2026-04-01`) with the `auto` permission policy. A call that the server denies under `auto` isn't cross-posted to the primary thread, the session-level event stream that the feed reads. The subagent doesn't stop either; it keeps running. Both the call's event and its error tool result exist only on that subagent's session thread, streamed at `/v1/sessions/{session_id}/threads/{thread_id}/stream`. To look back at the thread's complete history in Python:

```python
for event in client.beta.sessions.threads.events.list(
    thread.id,
    session_id=session.id,
):
    print(f"[{event.type}] {event.processed_at}")
```